Inside `EXAMPLES`, the Python string of sample conversations in Anthropic's customer support chatbot for the Claude API, every exchange follows one layout. A numbered opening tag starts it, `H:` precedes the customer's message, `A:` precedes the assistant's reply, and a matching numbered closing tag ends it. The single string contains all five exchanges, tagged `<example 1>` to `<example 5>`. The second one looks like this:

```text
<example 2>
H: Hi, what are your business hours?

A: Our business hours are Monday to Friday, 9 AM to 5 PM EST.
If you have any questions or need assistance, feel free to reach out during those times.
How else can I assist you today?
</example 2>
```